Thinking blocks should travel unchanged when a Claude conversation moves to another model or another platform. They are the response blocks that hold Claude's thinking, and the application should not edit them. If the receiving model can't read a given block, the API drops it, and that block is not billed. Not every switch keeps the reasoning.